**Decision guide: leaving PgBouncer transaction mode before release 0.20.0 of self-hosted Claude Managed Agents**

PgBouncer is a connection pooler that can sit between your servers and the database. If it runs in transaction mode, and that includes Azure's built-in PgBouncer, the upgrade has a version conflict. Release 0.20.0 requires PgBouncer 1.26 or later in that mode, and agents' sessions can end permanently otherwise. The old release, though, can stall behind 1.26 or later. The way through is to get out of transaction mode before upgrading.

First raise the limits. The database and any pool must allow 29 connections for each server on Docker Compose, or 58 for each server on Kubernetes. Then pick one of two routes.

**Connect directly.** This route takes the pooler out of the servers' path. Point the connection string (`database.url` on Kubernetes) at the database itself. Make the edit in the files of both releases, so that a rollback also connects directly, but apply it only to the release that is currently running.

**Use session mode.** This route keeps PgBouncer. Set `pool_mode` to `session` in `pgbouncer.ini` or in your provider's settings, and cover any override for your database or user. If you operate PgBouncer yourself, stop it with its `SHUTDOWN` command and start it again. A mode change with no PgBouncer restart makes some API requests fail, and sessions can go unanswered for several minutes unless the servers are restarted.

Either route can fail requests while it happens, so schedule it for a quiet time. Afterward, let any restart finish and start a session as a test. Transaction mode is an option again, on PgBouncer 1.26 or later, once you are certain you will stay on 0.20.0.